**Q: I'm new to plugins and a bit nervous about infrastructure tooling. Am I right that the Turf plugin's slash commands only run when I type them myself?**

Yes, that's right. The Turf plugin for Claude Code, an infrastructure-as-code tool built on OpenTofu, includes three commands, and each one runs only when you type it:

- `/turf:up` deploys or updates the infrastructure in a configuration directory.
- `/turf:destroy` tears down all infrastructure that a configuration directory manages.
- `/turf:guide` walks you through Turf hands-on with real examples.

Approval of plans is a separate rule. By default, Claude applies a low-risk plan itself and asks you before any other plan or a destroy, and your AGENTS.md or CLAUDE.md can change that.